`CMA_PG_USER` is a variable that the Docker Compose stack of self-hosted Claude Managed Agents requires. Without it, `docker compose up` stops with `required variable CMA_PG_USER is missing a value`. On a new install, add this line to `.env`:

```text
CMA_PG_USER=cma_server
```

Then start the stack again:

```bash
docker compose up --build -d
```

An upgrade of an existing stack is handled differently: leave the line out and follow the separate upgrade fix for a missing `CMA_PG_USER`.